Late in a day-long Claude Code session, a DevOps engineer who has run many different packaged workflows wonders whether the instructions from the morning's first one are still in play after the conversation was compacted.

They may not be. Those workflows are skills, folders in `.claude/skills/` whose full body loads when invoked. According to Anthropic's June 18, 2026 article on steering Claude Code, on compaction Claude Code re-injects invoked skills only up to a token budget. That budget is a total shared across all invoked skills, not an allowance per skill. When many skills have been invoked during a session, the oldest ones drop first.

His morning skill is therefore first in line to go. A root CLAUDE.md behaves differently, since Claude Code re-reads it after compaction.